# Questions and Answers: The Webview in Zoom's Layers API

These answers concern `drawWebView` and `clearWebView` in the Zoom Apps SDK Layers API, following the reference in the partner-built Zoom plugin in Anthropic's knowledge-work-plugins repository.

**What does the webview display?**
It displays the app's home URL as configured in `zoomSdk.config()`, rendered off-screen. The webview cannot be pointed at a different URL.

**Can an app show two webviews at once?**
No. Each rendering context allows a single webview.

**How large should it be in camera mode?**
After `runRenderingContext({ view: 'camera' })`, a full-screen webview sits at x 0, y 0 with `zIndex: 2`. Its size comes from the object that `zoomSdk.config()` returns: `config.media.renderTarget.width` defaults to 1280 and `config.media.renderTarget.height` defaults to 720. An overlay on the bottom third of the camera uses these values:

```javascript
await zoomSdk.drawWebView({
  x: 0,
  y: 480,
  width: 1280,
  height: 240,
  zIndex: 2
});
```

**Should the call include `webviewId`?**
Zoom's documentation is inconsistent here. The official guides use `webviewId` in their examples, including `{ webviewId: "xxx" }` for clearing, but TypeDoc v0.16.36 does not define it and shows `clearWebView()` without parameters. With one webview per app, the plugin's reference says the parameter may be vestigial and the guide's clearing example may be outdated. Its advice is to omit `webviewId` if in doubt.

**Does clearing the webview stop the app?**
It does not. `await zoomSdk.clearWebView();` hides the webview, and the app keeps running.